**I'm brand new to this. What do I need to install before Claude can operate apps on my laptop?**

Start with the latest version of Claude Desktop, which you can download or update at claude.com/download. The capability you're describing is computer use, in which Claude clicks, types, and opens apps on your screen. It works in Cowork and Claude Code inside the Claude Desktop application on macOS and Windows. If you already have the app, confirm that it's on the latest version before going further, because that is step one of setup. Computer use is in beta and needs a Pro, Max, or Ultra plan. Once the app is current, the next step is turning on the Enable computer use toggle in its settings.